IP addresses make poor names, as the developer of a laundromat chain's machine-fault explainer learned when a redeploy broke a hand-kept list of "trusted callers." The service runs under SPIRE, and the developer wants a label for it that lasts and that Anthropic can recognize.

The SPIFFE ID is that label. SPIFFE, the workload identity standard that SPIRE implements, assigns every workload a stable URI:

```text
spiffe://<trust-domain>/<path>
```

The service obtains proof of it on demand by calling the Workload API, through which SPIRE issues a JWT-SVID. A JWT-SVID is an ordinary signed JSON Web Token (JWT), and its `sub` claim is the SPIFFE ID.

With Workload Identity Federation, a federation rule registered with Anthropic matches that SPIFFE ID, and the fault explainer presents its JWT-SVID to Anthropic's token-exchange endpoint to authenticate to the Claude API.